**Q: I've written plenty of teasers by hand. What does the Investment Banking plugin's teaser skill expect under investment highlights?**

The teaser skill in Anthropic's anthropics/financial-services repository calls for 4-6 bullet points in the investment highlights part of its anonymous one-page teaser. It lists six themes for them: market leadership or positioning; revenue quality, meaning recurring percentage, retention and diversification; growth profile and trajectory; margin profile and expansion opportunity; management team strength; and strategic value or synergy potential. The highlights come after the short company description and before the financial summary, and they share a single page with the other four parts.